**Q: Who decides when Claude reviews the pull requests in a given repo? And can I ask for a review myself when I want one?**

Once Code Review is turned on for a Claude organization on a Team or Enterprise plan, an Owner can change each repository's setting for when reviews run.

You can also start a review on demand. Whichever option the repository is set to, someone with write access to that GitHub repository can start a review by posting this comment on a pull request:

```
@claude review
```

Write access is the condition: only a person who has it can start a review with the comment command.